A passing eval task may only mean the model never attempted the forbidden action, which reveals nothing about whether a tool would have blocked it. So when enforcement of a rule shifts from prompt to tool, the evidence has to come from a unit test that invokes the tool directly with a rule-breaking case and confirms the refusal. That requirement is part of the fold step in Anthropic's single-agent-loop-kit.